Once a file is stored in the Claude Files API, its expiry can't be modified. A Go developer therefore has to pick the lifetime before uploading, allowing for however long message requests will reference the file. In the Anthropic Go SDK, version 1.65.0 or newer with no beta header, that choice is made during the `client.Files.Upload` call through the `ExpiresInSeconds` parameter.